A strategy analyst drafting her company's AI goals wonders whether "hours saved" is the right target or too small a one. Block set both kinds of goal, according to Anthropic's case study on its use of Claude in Databricks with the codename goose agent. Block aimed to save 30% of employee time through AI in 2025. Its broader goal was to shift from being constrained by delivery speed to being limited only by how fast it can innovate. Bradley Axen, Block's Principal Data and Machine Learning Engineer, argued that time saved has no cap at the whole workday: "The ceiling isn't saving 100% of your time. It's actually higher because you can have a whole team of agents working on your behalf, doing more than you could alone." The 30% figure was Block's aim, not a reported result.